# Worked Example: Paging Through 150 Patients

The pagination reference of the fhir-developer skill in Anthropic's Claude for Healthcare plugin (repository anthropics/healthcare) shows an async Python handler for FHIR patient searches. The reference defines `_offset` as a 0-based starting index with default 0. It also lists `_page`, a 1-based page number with default 1, as an alternative, but this handler takes only `name`, `_count` (page size, default 10) and `_offset` (default 0).

```python
@app.get("/Patient")
async def search_patients(
    name: str = None,
    _count: int = 10,
    _offset: int = 0
):
    results = db.query_patients(name=name, limit=_count + 1, offset=_offset)
    has_more = len(results) > _count
    results = results[:_count]

    base_url = f"{BASE_URL}/Patient"
    params = f"name={name}&_count={_count}" if name else f"_count={_count}"

    links = [
        {"relation": "self", "url": f"{base_url}?{params}&_offset={_offset}"}
    ]

    if _offset > 0:
        prev_offset = max(0, _offset - _count)
        links.append({"relation": "previous", "url": f"{base_url}?{params}&_offset={prev_offset}"})

    if has_more:
        links.append({"relation": "next", "url": f"{base_url}?{params}&_offset={_offset + _count}"})
```

Suppose 150 patients match `name=Smith` and `_count` is 10.

**At `_offset=0`**, the query asks for 11 rows and receives 11, so `has_more` is true and the list is trimmed to 10. The links are `self` and `next` (offset 10). No `previous` link appears, because the offset is not above zero.

**At `_offset=5`**, subtracting 10 would give a negative number, so `max(0, _offset - _count)` sets the `previous` offset to 0. The `next` offset is 15.

**At `_offset=140`**, only 10 rows remain, so `has_more` is false. The links are `self` and `previous` (offset 130).

On all three requests the `total` of the returned Bundle, the resource that wraps the results, is 150. The handler fills it with a separate count query, `"total": db.count_patients(name=name)`, and does not take it from the page size.